Neither the user nor their Claude client ever holds the tokens that open the user's data in the Microsoft Graph API. Signing in with a work or school account yields an access token for the connector's MCP server only, and that server, using confidential client credentials, exchanges it for Graph access. The Claude backend encrypts access and refresh tokens while caching them, and PKCE (Proof Key for Code Exchange) guards the authorization code. This two-stage design in the Microsoft 365 connector for Claude is the OAuth 2.0 On-Behalf-Of (OBO) flow.